Two tickets about approval prompts land in Kwame's helpdesk queue on the same afternoon. An account manager says one connector asks for permission every single time she uses it. An engineer says Claude keeps stopping to have him approve actions. They sound alike, but in Claude Enterprise they point to different controls in Organization settings.

For the account manager, Kwame looks at the connector policies and at whether Always allow for connector tools is on. The same two checks apply when a connector is blocked.

For the engineer, he checks whether Automatically approve mode is allowed. In unified Claude, the experience that merges chat and Cowork, Claude by default works on files and code in its cloud workspace on its own and asks before most actions outside it. The organization decides whether users can change that.